After defining an agent in Claude Managed Agents (beta), an application should save both the agent's identifier and its version, exposed as `agent.id` and `agent.version`. Later sessions use the ID to reference the agent, and the version allows a session to pin explicitly. These values come from the one-time call that also sets `model`, `system`, `tools`, `mcp_servers` and `skills`. That call is `POST /v1/agents`, or `agents.create()` in the SDKs.